The coordinator of a volunteer training program is tired of taking attendance by hand and asks a developer to log who arrived and who left early. The partner-built Zoom plugin for Claude describes two webhook events, notifications that Zoom sends to the app, for this job. Its meeting event reference says `meeting.participant_joined` fires when a user joins and carries `participant.user_id`, `participant.user_name` and `participant.join_time`. When a user leaves, `meeting.participant_left` fires with `participant.user_id` and `participant.leave_time`. The user ID appears in both lists, and the plugin's sample uses it to match a departure to the arrival stored earlier:

```javascript
const p = meeting.participants.find(
  p => p.user_id === payload.object.participant.user_id
);
if (p) {
  p.status = 'left';
  p.leave_time = payload.object.participant.leave_time;
}
```

Each volunteer's record then holds a name, a join time and a leave time.